Leaving part of a policy out of a regulatory gap analysis is the user's decision, but in Anthropic's regulatory-legal plugin it cannot be left undisclosed. A permanent "⚠️ SCOPE LIMITATION" banner goes above the header and follows the result into every downstream artifact. It tells readers that the exclusion was made at user request, that the full policy is not reflected, and that gaps in the excluded area are not identified. Claude applies this to any excluded section, requirement or category under the scope integrity rules of the claude-for-legal policy-diff skill.